**Q: The workspace ID is already in the URL when I list rate limits on Claude Platform on AWS. So the workspace doesn't show up anywhere else in the request, correct?**

A workspace ID appears in one more place. Anthropic's Claude Platform on AWS example for List Workspace Rate Limits has a workspace ID in the path and also sends an `anthropic-workspace-id` header:

```bash
curl https://aws-external-anthropic.$AWS_REGION.api.aws/v1/organizations/workspaces/$WORKSPACE_ID/rate_limits \
    -H 'anthropic-version: 2026-10-21' \
    --aws-sigv4 "aws:amz:$AWS_REGION:aws-external-anthropic" \
    --user "$AWS_ACCESS_KEY_ID:$AWS_SECRET_ACCESS_KEY" \
    -H "x-amz-security-token: $AWS_SESSION_TOKEN" \
    -H "anthropic-workspace-id: $ANTHROPIC_AWS_WORKSPACE_ID"
```

Two separate variables are involved. `$WORKSPACE_ID` fills the `workspace_id` path parameter, which identifies the workspace whose rate limits are listed. `$ANTHROPIC_AWS_WORKSPACE_ID` fills the header. The header is sent in addition to the path value and does not replace it.